**`running` status while a call waits on the client**

`running` is the status that a Claude Managed Agents session with async tools keeps for as long as anything else can continue. Async tools let the agent go on working while its calls run, so one call waiting on the client does not necessarily make the session idle. For that call, neither the `session.status_idle` event nor the `session.status_idled` webhook is guaranteed to arrive. The client's cue to answer is the call's own tool-use event, at the moment it comes in.